`periods.json`, written by the compute engine of the morning-plant-pulse skill in Anthropic's Claude for Manufacturing plugin, holds three roll-ups for every production day: Day, Week and Month-to-date. The week runs Monday to Sunday, and the roll-ups carry their partial marking. A companion file, `figures-short-page.csv`, holds every value found in those roll-ups. Both files serve the short Operations page.